**Questions and answers: problems during M5Stack onboarding with m5-onboard**

The answers below reflect the m5-onboard skill in the cwc-makers plugin, which flashes UIFlow 2.0 firmware and installs apps on M5Stack devices.

*Why is Claude told to ask which model I have when I say "Cardputer"?*
The Cardputer and the Cardputer-Adv have the same form factor and both use an ESP32-S3, but each needs its own firmware image. Flashing the wrong one boot-loops the device. The detection script, `detect.py`, cannot settle the matter before UIFlow is on the board, because the native USB-JTAG VID is identical and no pre-flash I2C probe exists.

*Can flashing start without my touching the device?*
It cannot on native-USB boards such as the Cardputer. The skill states that there is no software path and that a manual button press is required. On the back of the device, hold G0, briefly press and release RST while still holding G0, keep holding for about one more second, and let go.

*How do I know whether that worked?*
A fully dark screen means download mode is active. A reboot into UIFlow means G0 was released too early.

*My flashed device seems broken. What should be run?*
The skill calls for `smoke_test.py`, a check of I2C, the LCD, the speaker and the buttons. It is also the script to use for learning what is on the bus or what the device can do.

*What does `--apps buddy` install?*
When passed to the `onboard.py` script, `buddy` points to the `buddy/device/` directory, holding a custom launcher, Hello, the Claude Buddy BLE client and Snake. Claude Buddy, Snake and Hello communicate over BLE or USB. A value other than `buddy` is read as a filesystem path.